**Listing the settings in effect for Claude Tag channels and workspaces**

To see the values that apply in each Slack channel or workspace, inherited ones included, a caller of the beta Claude Tag API accepts two conditions. First, an unreadable settings level (a layer that values are inherited from) produces a 503, since the API will not resolve settings against a level it could not read. Second, pagination is tied to the mode: a `page` cursor continues only a request with a matching setting of the option. That option is `include_inherited=true`, accepted by both list endpoints:

```
GET /v1/organizations/claude_tag/slack_channels
GET /v1/organizations/claude_tag/slack_workspaces
```